The last branch of the fast decision tree in the Zoom plugin's Video SDK Unity runbook deals with updates: "Inconsistent behavior after update -> wrapper/native SDK version mismatch." The same runbook advises re-checking SDK version compatibility before deployment updates. It covers Zoom Video SDK integrations in Unity and is published within the partner-built Zoom plugin in Anthropic's knowledge-work-plugins repository.